A technical writer polishing the messages in a Windows script for the claude-for-msft-365-install plugin would like to swap a hyphen for a long dash so the text reads better.

That small edit would break the plugin's rule that `.ps1` files must be pure ASCII, which `scripts/check.py` enforces. The plugin's `verify` skill explains why. Windows PowerShell 5.1 reads a `.ps1` file that has no BOM (byte order mark) as ANSI. An em dash then decodes to mojibake, garbled characters, that contain `"`. The stray quotation mark terminates a string and breaks the parse.

This has happened: `clear-addin-cache.ps1` shipped broken this way, and no macOS check caught it. The writer keeps the plain hyphen and runs the check from the repository root before committing:

```bash
python3 scripts/check.py
```